**All I have is a `session` object and a new GitHub token. How many Python calls until my Claude Managed Agents repo mount uses it?**

Two: one finds the resource ID of the mounted repository, and the other submits the new token. With the Python SDK and Claude Managed Agents (beta):

```python
repo_resource_id = client.beta.sessions.resources.list(session.id).data[0].id

client.beta.sessions.resources.update(
    repo_resource_id,
    session_id=session.id,
    authorization_token="ghp_your_new_github_token",
)
```

The first line reads the `id` of the first resource in the list, a value that looks like `sesrsc_01ABC...`. The update takes that resource ID as its positional argument, with the session ID and the token passed by keyword. Because `data[0]` is simply the first item, check that it is the repository you mean when the session has several resources.